To tell the Claude API which user profile an action link is for, a caller writes that profile's ID into the request path. These IDs begin with `uprof_` and are passed as strings. In the Create Action URL endpoint, the slot that receives the ID is the path parameter `user_profile_id`, and the route has no other path parameter. With the ID stored in a shell variable, the address looks like this:

```
https://api.anthropic.com/v1/user_profiles/$USER_PROFILE_ID/action_urls
```